A rooftop cinema in Paris checks conditions each afternoon before confirming the evening screening. Its Python script on Claude Sonnet 5 compelled the lookup with `tool_choice={"type": "tool", "name": "get_weather"}`. Claude Sonnet 5.6 answers that setting with a 400 error.

The rewritten call uses `auto`, turns on strict tool use, and names the tool in the user message:

```python
client.messages.create(
    model="claude-sonnet-5-6",
    max_tokens=1024,
    tools=[{**tool, "strict": True} for tool in tools],
    tool_choice={"type": "auto"},
    messages=[
        {
            "role": "user",
            "content": "What's the weather in Paris? Use the get_weather tool.",
        }
    ],
)
```

This is the minimal form. The production request should also set an effort level and leave room in `max_tokens` for thinking, or the response can end before the call. The list comprehension marks every tool as strict, whereas real code should mark only those that need it. Claude Sonnet 5.6 can also answer without calling `get_weather`, so the script handles that case.